**I have a dozen changes to make to our multi-agent system. In what order does Anthropic's single-agent-loop-kit want them, and can I deviate?**

The worklist in the kit's `skill/templates/PLAN.md` template sets the order by group: merges first, then folds, then as-tool changes. A merge combines subagents that always run together, a fold turns a subagent into a skill and tools in the main agent, and an as-tool change keeps a subagent but calls it as a tool. Inside each group, the highest traffic goes first. Each change takes one line:

```
- [ ] 1. `<change>` · variant: · compared with: · result:
```

Deviating is provided for. If the person takes the list out of order, the template says to note that in the worklist.